**Where does the try block go with `messages.stream()`?**

Claude API, Python. Around the for loop, or around the whole `with`? And which handlers?

**Answer:** Put it around the entire `with` statement, then catch three exceptions in the order shown:

```python
try:
    with client.messages.stream(
        model="claude-opus-5-6",
        max_tokens=64000,
        messages=[{"role": "user", "content": "Draft a toast"}]
    ) as stream:
        for text in stream.text_stream:
            print(text, end="", flush=True)
except anthropic.APIConnectionError:
    print("\nConnection lost. Please retry.")
except anthropic.RateLimitError:
    print("\nRate limited. Please wait and retry.")
except anthropic.APIStatusError as e:
    print(f"\nAPI error: {e.status_code}")
```

`anthropic.APIConnectionError` means that the connection was lost, so retry. `anthropic.RateLimitError` means that you were rate limited, so wait before retrying. `anthropic.APIStatusError` comes last and handles other API errors, with the status available as `e.status_code`.